**Context7 API key: optional**

The Context7 API key is an optional credential for the Context7 plugin, which brings current library documentation into Claude Code. If no key is supplied, the plugin connects anonymously and shares the anonymous rate limits. Supplying a key lets the user draw on their own Context7 plan instead. Keys are created in the Context7 dashboard at context7.com/dashboard. Upstash maintains the plugin, which appears in Anthropic's claude-plugins-official repository as a third-party entry.